**Default fallback is on, yet the request stays declined**

A developer sends this setting, receives a refusal, and sees that no second model tried to answer:

```json
{"model": "claude-haiku-5-5", "fallbacks": "default"}
```

Nothing is misconfigured. No model is permitted to step in for Claude Haiku 5.5 on Claude Platform, so the default routing has nowhere to send the refusal. Naming backup models by hand doesn't help, since a `fallbacks` list on this model produces a 400 error. Claude Haiku 5.5 is the model without server-side fallback.